Unrolling is one of two ways to remove a recursive `$ref` from a custom tool's `input_schema` so that the tool works with programmatic tool calling on the Claude API (Claude's code calling your tools, code execution version `code_execution_20260120` or later). You write the nesting out to a fixed depth and cover anything deeper in the `description` of the innermost level:

```json
{
  "type": "object",
  "properties": {
    "child": {
      "type": "object",
      "properties": {
        "child": { "type": "object", "description": "Deeper levels repeat this shape." }
      }
    }
  }
}
```

The second way replaces the recursive property with a plain `{"type": "object"}` and explains the expected shape in its `description`.